Orders for a coffee subscription business live at `example.com`, while shipping and billing sit on subdomains such as `ship.eu.example.com`. The developer wants one stored token to reach all of them and is deciding how few entries will do.

With the Claude Tag API (a beta for Claude Enterprise organizations only), a credential's `allowed_hosts` field lists the hosts that get the secret. The wildcard `*.example.com` matches every host under `example.com` at any depth, yet it leaves out `example.com` itself. A plain entry, such as `api.example.com`, matches that host and nothing else. Covering the bare domain and its subdomains therefore takes two entries:

```json
{
  "allowed_hosts": ["example.com", "*.example.com"]
}
```

Broader shortcuts fail. The API refuses `*` alone, and it refuses `*.` entries that span hosts of unrelated owners, such as `*.com` or `*.github.io`.